**No API guarantee on values or citations in Claude field extraction**

One-line-per-field extraction with the Claude API citations feature carries no guarantee that every field gets a value, and none that every field gets a citation. Code has to test both after parsing. In this Python example, `parsed` is the application's own dictionary that maps each field name to its value and citation list:

```python
for name in ["grass_color", "sky_color"]:
    field = parsed.get(name)
    if not field or not field["value"] or not field["citations"]:
        print(f"{name} lacks a value or a citation")
```